**Q: What can a component's backend side do in the UI design proposed for the Claude Agent SDK email agent demo? I especially want to show an error-level notice.**

The undated proposal defines `ComponentContext` for backend operations, and its `notify` takes an optional `type` of `'info'`, `'success'`, `'warning'` or `'error'`. The context also reads and writes UI state (persistent application data) through `uiState`, runs an action with `triggerAction`, which resolves to an `ActionResult`, and records messages with `log`.

```typescript
interface ComponentContext {
  uiState: {
    get<T>(stateId: string): Promise<T | null>;
    set<T>(stateId: string, data: T): Promise<void>;
  };
  triggerAction: (templateId: string, params: Record<string, unknown>) => Promise<ActionResult>;
  notify: (message: string, type?: 'info' | 'success' | 'warning' | 'error') => void;
  log: (message: string, data?: Record<string, unknown>) => void;
}
```

For your case, pass `'error'` as the second argument to `notify`. This TypeScript interface is planned work, still unchecked on the proposal's checklist.